**Worked example: a Flutter app with its own video screens**

Suppose a team is writing a mobile app in Flutter for both iOS and Android. It wants live video inside screens of its own design, with chat alongside the video and the ability to record a session. The team has the Zoom plugin for Claude, a partner-built plugin in the anthropics/knowledge-work-plugins GitHub repository that helps plan, build and debug Zoom integrations.

The team compares its needs with the plugin's Flutter Video Sessions use case, the flow for custom real-time video sessions in a Flutter mobile app. Wanting its own screens matches the condition of needing full control over UI/UX rather than the Zoom Meeting UI. Targeting iOS and Android in Flutter matches the platform condition. Chat and recording are two of the helper-driven features the use case names; share and transcription are the other two.

Having confirmed the fit, the team plans around the typical flow that the use case describes for the Zoom Video SDK. Its backend takes on one job: signing a short-lived Video SDK JWT (JSON Web Token). The Flutter app handles the rest. First it initializes the SDK and binds event listeners. Next it joins the session and activates media and helpers, which for this team means the chat and recording features. When the session ends for a user, the app leaves and performs its cleanup explicitly.